**Q: The Zoom plugin's `cobrowse-sdk` skill has a RUNBOOK.md. So every agent skill needs one of those, right?**

No. The Cobrowse 5-Minute Preflight Runbook, part of the partner-built Zoom plugin in the anthropics/knowledge-work-plugins repository, says of itself that it is "an operational convention (recommended), not a required skill file." The file it names as the standard entrypoint for an agent skill is `SKILL.md`. It adds that `SKILL.md` has a second use as a navigation convention for larger skill docs. The Cobrowse runbook is therefore a recommended extra, meant to be worked through before deep debugging of a Zoom Cobrowse integration, while `SKILL.md` is where a skill starts.